**Working-thread limit and agent limit of a single run**

The working-thread limit and the agent limit bound the size of one workflow run, the execution of an agent-written program in Claude Managed Agents (beta). The first is 64 threads working at once, a number the API doesn't guarantee. At that point the run creates no more threads until one finishes. The second is 1,000 agents started over the run's whole life. When the workflow asks for more, the server starts no further agent and the run ends with `thread_limit_error`.